`CLAUDE_CODE_MAX_CONTEXT_TOKENS` takes the size of the context window, counted in tokens. A value of `500000`, for example, declares a 500,000-token window. In Claude Desktop on an LLM gateway, the number replaces the 200K tokens that a session would assume for a model ID it doesn't recognize, and has no effect elsewhere. It is entered per device in the `env` block of Claude Code managed settings; new managed settings can replace Claude Desktop's policy, including the sandbox.